**Q: I assumed the free district version would be a stripped-down chat app with tighter limits. What do our staff really get?**

Staff in a Claude for Teachers school or district organization get the full Claude Enterprise product at no cost. That covers Claude on web, desktop, and mobile, plus Claude Code, Cowork, and Claude Design. The usage allowance is the same one that an individual Claude for Teachers account has. What a teacher sees depends on the organization's admins, who choose which features, models, and connectors are enabled. Claude for Teachers is free for verified US K-12 educators through July 30, 2028.